# Onboarding letter: seeing your Anthropic Go SDK calls as spans

Welcome to the team. Before you change our Claude integration, get OpenTelemetry tracing running on your machine so that each span from the Anthropic Go SDK prints to your console.

You will import four OpenTelemetry packages:

```go
import (
    "go.opentelemetry.io/otel"
    "go.opentelemetry.io/otel/exporters/stdout/stdouttrace"
    "go.opentelemetry.io/otel/propagation"
    sdktrace "go.opentelemetry.io/otel/sdk/trace"
)
```

In that order, they give you the registration functions, the console exporter, the propagator and the tracer provider. The exporter decides where spans go, the provider is built around the exporter, and the propagator is what lets the SDK send a `traceparent` header.

Next comes the setup itself:

```go
exporter, err := stdouttrace.New(stdouttrace.WithPrettyPrint())
if err != nil {
    panic(err)
}
provider := sdktrace.NewTracerProvider(sdktrace.WithSyncer(exporter))
defer provider.Shutdown(ctx)
otel.SetTracerProvider(provider)
otel.SetTextMapPropagator(propagation.TraceContext{})

client := anthropic.NewClient()
```

Creating the exporter can fail, so keep the error check. The deferred `provider.Shutdown(ctx)` goes right after the provider is built, both registrations follow, and the client comes last. Run the block early, because the tracer provider has to be registered before the first call that you want traced.

One more thing will help while you experiment. Our test script makes many calls that would clutter your console, and you do not need a second program to silence them. A traced client and an untraced one can live in the same process:

```go
client := anthropic.NewClient(option.WithTracerProvider(provider))
quietClient := anthropic.NewClient(option.WithoutOpenTelemetry())
```

Send the call you are studying through `client`, and send the rest through `quietClient`.